**What does a dream need as input, and how many sessions can I feed it?**

A dream in Claude Managed Agents (research preview on the Claude API) is an asynchronous job that builds a reorganized memory store, and it takes two inputs.

The first is a memory store that already exists. Claude verifies its contents, removes duplicates and reorganizes it. The second is a set of sessions, at least 1 and at most 100. Claude mines their past transcripts for patterns and insights and folds what it finds into the output store.

So a single session is enough to run a dream, while a list of 150 sessions is over the limit for one job.